Both checkers have come back with nothing to report on a platform engineer's dependency map, and she now needs a list of work items, with target file names, that later steps of the port can consume.

In the Claude Code Migration Kit, `prompts/01-dependency-map.md` makes this the closing action once a review round is clean. Claude generates the work manifest from the migration order:

```
python3 scripts/make_manifest.py --order migration/depmap/order.txt --out migration/manifest.tsv --sub '<source prefix>=<target prefix>' --sub '<source ext>=<target ext>'
```

The `--sub` substitutions encode the naming rules in §4 of the rulebook. Claude reports the unit count from `wc -l`, not a narrated total. The resulting file, `migration/manifest.tsv`, is what the queue in prompt 04 reads, and this step is where it comes from.